**Where rare events and hypothesis-generating measures belong**

Some clinically important events are expected to happen too infrequently to show a treatment effect, and some endpoints are thought less likely to show an effect yet are included to explore new hypotheses. Both kinds may be exploratory endpoints, which a protocol should still specify. They sit under tertiary/exploratory objectives, whose role is to explain or support primary analysis findings and suggest hypotheses for later research, according to `FDA-Clinical-Protocol-Template.md` in the clinical-trial-protocol skill of the anthropics/healthcare repository.